Devon teaches high school chemistry and publishes a simple class website through Hostinger. He uses Claude Code, but he has never set up Node.js or npm, and he worries that linking Claude to his hosting account will mean installing those tools and keeping a background server running on his laptop.

None of that is needed with the Hostinger Connector plugin from the Claude marketplace. The plugin connects Claude to Hostinger's remote MCP server, the server through which Claude reaches Hostinger's services. Since that server is remote, there is nothing to install on Devon's machine: no Node.js, no npm and no local server. On first use he signs in through his browser with OAuth, and after that he can ask Claude Code for something like "deploy my static site to Hostinger".